Android-MCP, a lightweight MCP server that lets AI agents operate Android devices, counts "Real-Time Interaction" among its key features. Its Claude marketplace listing attaches a number to that label: typical latency between actions ranges from 2 to 4 seconds. The range is the listing's own figure, and it is given as typical for the delay between one action and the next.